**Projected service-account tokens: a file instead of an STS call**

Projected service-account tokens are OIDC-compatible tokens that Kubernetes natively places on disk in a pod. For Claude API Workload Identity Federation on Amazon EKS, the Anthropic SDK can read one from a file path, so the workload makes no AWS STS call. Compared with the STS path, AWS configuration is two steps shorter. The limits are that it functions only inside a pod, and that it also needs `kubectl` access and a cluster with an IAM OIDC provider enabled.